Plugins from Anthropic reveal their IDs through a Claude Tag Bundle, which loads plugins into Claude's Slack sessions, because the Plugins API doesn't list them. Pick a Bundle that should actually run the plugin and read its plugins with the Claude Tag API (beta, Claude Enterprise only). Add the plugin to that Bundle in claude.ai, then read the plugins a second time. The `plugin_` ID that wasn't there before is the one you need, and it works with other Bundles as well.